**I can log in to Claude for Government fine, but I can't send Claude anything. Is my login broken?**

A working login with no ability to chat is what happens when you have no seat. Open the Account tab and look at Seat tier, the field that sets your Claude usage and allowed models. If it reads "No seat assigned," you can sign in and see the portal, but you cannot send any messages to Claude. The Usage tab confirms it with slightly different wording: it shows "No seat tier assigned" where your allowance would normally be.

Ask your organization's owner to assign you a seat. The Account tab is read-only, so a person with the User role can't fix this there.